**Every turn includes a geography check**

Each turn that a Claude Managed Agents session serves repeats a validation that already ran twice before it: once as the agent was saved and once as the session was created. The question every time is whether the workspace permits the geography that the agent is pinned to. What gets compared is the pin, `inference_geo` in the `model` object (for example `"us"`), and the workspace allowlist, which is named `allowed_inference_geos`.